**Session lifecycle (Zoom Cobrowse SDK)**

The session lifecycle of the Zoom Cobrowse SDK is the complete flow that a co-browsing session passes through. According to the `zoom-cobrowse-sdk` skill in the partner-built Zoom plugin for Claude (GitHub repository anthropics/knowledge-work-plugins), it has five stages in this order: init → start → PIN → connect → end. The skill counts the lifecycle among the foundational concepts, documents it in `concepts/session-lifecycle.md`, and recommends that guide to newcomers for understanding the customer and agent flow.